The smallest useful Terraform setup for Claude Managed Agents defines an environment, defines an agent, and publishes both IDs. Sessions aren't created by the beta Anthropic provider, so whatever IDs a session requires must leave the configuration through `output` blocks.

```hcl
resource "anthropic_beta_environment" "dev" {
  name   = "my-dev-env"
  config = { cloud = { networking = { limited = {} } } }
}

resource "anthropic_beta_agent" "assistant" {
  name  = "Coding Assistant"
  model = { id = "claude-opus-5-6" }
  tools = [{ agent_toolset_20260401 = {} }]
}

output "agent_id" { value = anthropic_beta_agent.assistant.id }
output "environment_id" { value = anthropic_beta_environment.dev.id }
```